The Mollie MCP server, offered as the Mollie plugin in the Claude marketplace, makes the Mollie API usable by AI agents as a set of named tools. Its payment tools include `CreatePayment`, `CreatePaymentForCustomer`, `GetPayment`, `AggregatePayments` and `GetPaymentMethod`. Two further tools in the listing are named for captures: `CreateCapture` and `GetCapture`.